**Billed for code execution although the tool was never called**

A Claude API request can incur execution time for the code execution tool without a single tool call. It happens when the request includes files and is billed by time, meaning that no `web_search_20260209`, `web_fetch_20260209` or later version is present. The reason is that the included files are preloaded onto the container, the sandbox where code would run, whether or not any code ends up running.